**"Invalid redirect" in Zoom OAuth**

"Invalid redirect", also called a redirect mismatch, is an OAuth error covered by the Team Chat API troubleshooting guide in the Zoom plugin, a partner-built Claude plugin in Anthropic's knowledge-work-plugins repository on GitHub. The guide's fix concerns the token exchange, the step where an app obtains its access token. The redirect URL sent in that exchange must exactly match the one configured for the app in the Zoom Marketplace.